**Does `claude plugin validate` fail outright if my plugin's TypeScript hooks have type errors?**

Only when you pass `--strict`. Claude Code 2.1.323 added type checking of a plugin's TypeScript hooks module to `claude plugin validate`, and each finding is reported as a warning. With `--strict`, the command fails on such a finding.

The same release gave the command a second addition for mod authors. `claude plugin validate` now shows the `$` nouns that a mod's `engine.create` hook adds, withholds or replaces. A single validation therefore covers both the types in the hooks module and what the `engine.create` hook does to the `$` nouns.